**Finding metric and event names for Agent SDK telemetry**

To learn what a metric, log event, or attribute is called in the OpenTelemetry data exported by a Claude Agent SDK application, look at what Claude Code emits. Both use one CLI, and the SDK adds no telemetry of its own, so the names match. They are documented in the Monitoring reference for Claude Code.